More than 30 programming languages are covered by one code analysis plugin for Claude, among them C++, Go, Rust, Java, TypeScript, JavaScript and Python. That plugin is Serena, an MCP server found in the Claude plugin marketplace. The marketplace page attributes its precise understanding of code to integration with the Language Server Protocol, and the seven named languages are examples from the larger supported set.